# Worked example: an iOS team on Amazon Bedrock

An administrator deploys Claude Desktop on third-party (3P) to Macs that run macOS 15 and have Xcode. The app connects directly to Amazon Bedrock, gets its configuration from an MDM profile, and isn't managed from the Enterprise Admin Console. The profile sets `allowedWorkspaceFolders`.

**Simulator testing.** The administrator sets `iosSimulatorEnabled`, which is off by default, to `true`. Code shows the **iOS Simulator** pane, and Claude can build, launch, tap, and type in iOS apps. These tools run outside the sandbox, so the folder list doesn't bind them, and neither would `allowedEgressHosts` or `blockReadsOutsideWorkingDirectories`. Builds run project scripts, and the simulator reaches the Mac's network and home folder files.

**A Linux server.** Running Code sessions there over SSH stays off until the administrator allows hosts, because a session can send the inference credential to the host.

**Code Mode**, the experimental feature in which Claude writes scripts that call its tools. This setup is one where users can enable it, locally and on Linux and macOS SSH hosts, as with direct connections to Amazon Bedrock Mantle, Google Cloud's Agent Platform, or Microsoft Foundry. Here it stays off, because `allowedWorkspaceFolders` is set on an MDM-configured device. On such devices, and those using a bootstrap server, a tool removed by `disabledBuiltinTools`, an `"ask"` in `builtinToolPolicy`, or an `allowedEgressHosts` without `*` (unless Code Mode is allowed where the sandbox is required) has the same effect. An SSH session already in Code Mode may remain so until archived or deleted.

**Mods.** Developers can load their own mods, which execute outside the sandbox, and the administrator chooses to stop user-installed mods from loading.